**A loose setting versus an expired attestation**

Two separate conditions in Security posture results from the Claude Compliance API have similar names and no connection. In one, an attestation has reached its end date, as on this abridged manual control:

```json
{
  "id": "oauth_conditional_access",
  "status": "not_attested",
  "attestation": {"state": "review_due"}
}
```

In the other, an automatic control holds a value looser than recommended, which says nothing about any end date. The first is the attestation state `review_due`; the second is the control status `review`.